**Q: Do I have to write a pagination loop to print every version of a plugin in Python? We have one with a long upload history.**

A plain `for` loop is enough. In the Anthropic Python SDK, the object returned by `client.organization.plugins.versions.list` fetches more pages automatically as you iterate, so passing `limit=50` does not stop the loop at 50 versions.

```python
client = anthropic.Anthropic()

versions = client.organization.plugins.versions.list(
    "plugin_01Hq3vX8kZcN2mB7pR4tY9wL", limit=50
)

# Automatically fetches more pages as needed.
for version in versions:
    print(f"{version.id}: {version.manifest_version}")
```

The first argument is the plugin ID. Each item exposes fields such as `version.id` and `version.manifest_version`, newest version first. This call belongs to the Plugins API, which is for Claude Enterprise organizations, and it needs an Enterprise Admin API key with the `read:plugins` scope.